The Zoom plugin's Linux Video SDK guide, in Anthropic's knowledge-work-plugins repository, compares four ways of turning YUV420 video frames into RGB and rates each on performance and complexity.

| Method | Performance | Complexity |
|---|---|---|
| Manual CPU | Slowest | Simple |
| libyuv (SIMD) | Fast | Simple |
| SDL2 YUV texture | Very Fast | Simple |
| OpenGL shader | Fastest | Complex |

By this ranking, three of the four methods are simple to implement, and only the OpenGL shader is rated complex.